**Q: My Claude Platform MCP tunnel proxy has a single route, for the MCP server. Can it carry OAuth calls to the auth server as well, and what do I edit?**

It can. With MCP tunnels on Claude Platform (research preview), the first step in sending backend OAuth calls through the tunnel is a second entry under `routes`, next to the MCP one:

```yaml
routes:
  mcp: http://your-mcp-server:8080
  auth: http://your-auth-server:8080
```

Restart the proxy after editing `routes`. On Docker Compose, run `docker compose restart mcp-proxy`; on Helm, run `helm upgrade`. The route is only part of the setup: the authorization server's discovery metadata and the MCP server's protected-resource metadata also need to reference the tunnel hostname, `https://auth.<tunnel-domain>`.